**Bedrock desktop-automation agent: is changing the model ID enough?**

*It clicks through an internal app using Claude Sonnet 5.5 on Amazon Bedrock. The request declares the tool `computer_20251124`. Target model is Claude Sonnet 5.6.*

Changing the ID alone gets you a 400 error. Claude Sonnet 5.5 accepts the `computer_20251124` computer use tool on Amazon Bedrock, but Claude Sonnet 5.6 rejects it and requires the toolset. The migration has two parts: replace the tool with `computer_toolset_20260801`, and update your agent loop to work with the toolset. Since this changes your tools, make the switch in new conversations. On Claude Sonnet 5.6, changing tools ahead of a thinking block that you send back can trigger a "bound to a different conversation" 400 error.